**startShareView() and startShareScreen()**

`startShareView()` and `startShareScreen()` cover the two directions of screen sharing in the Zoom Video SDK for Web. The first is for receiving a screen share and is used together with the `active-share-change` event. The second is for sending one, and the app checks `isStartShareScreenWithVideoElement()` to pick the correct element type. The Zoom plugin's video-sdk/web skill documents patterns for both methods in `examples/screen-share.md`.